The communication guidance in the incident-response skill, part of Anthropic's Engineering plugin, asks for clear, factual updates delivered at a regular cadence during an incident. Each update is meant to include four things: what's happening, who's affected, what the team is doing, and when the next update is. The guidance applies to the status updates Claude drafts while an incident is open.